# What changes when standalone Claude Code configuration becomes a plugin

Claude Code can use skills, agents, and hooks directly from a project's `.claude/` directory. A plugin packages such components in one directory with a `plugin.json` manifest so that they can be shared or installed in several projects. Converting from the first form to the second relocates files and doesn't require rewriting them. The copy commands, such as `cp -r .claude/agents my-plugin/`, use relative paths, so they must run from the project root, the directory containing `.claude/`. The finished plugin isn't tied to that spot and can be moved anywhere.

Hooks start in a different place from skills and agents: the `hooks` object in `.claude/settings.json` or `.claude/settings.local.json`. That object is copied into a new file, `my-plugin/hooks/hooks.json`, in the same format it already had.

Names change for skills and agents. The plugin's copies gain the plugin name as a prefix, and the originals stay loaded for as long as they remain under `.claude/`. In a plugin named `my-plugin`, a `deploy` skill answers to both `/deploy` and `/my-plugin:deploy`, while a `reviewer` agent shows up to Claude as two subagents, `reviewer` and `my-plugin:reviewer`.

Those two subagents are not always equivalent. Plugin agents ignore four fields: `permissionMode`, `hooks`, `mcpServers`, and `initialPrompt`. If the original `reviewer` file sets `mcpServers`, for instance, the plugin's copy disregards that setting. An agent file in `.claude/agents/` that uses any of the four fields should be kept when the other copied originals are deleted.